A shipyard's upload script treats every server error alike: it logs "nothing was saved" and moves on. After one `503`, an administrator doubts that message and wants to know what actually happened to the maintenance-checklist plugin's new build.

The error code decides the answer. When `POST /v1/organizations/plugins/{plugin_id}/versions` in the Claude Enterprise Plugins API returns `503` with `registration_pending`, the version was stored, but its registration did not complete. Logging it as unsaved is wrong.

The script should give this code its own branch:

- For `503 registration_pending`, report that the version was stored and its registration is incomplete.
- For any other `5xx`, report that the version might have been stored. Checking this requires the plugin's `latest_version_id`, recorded before the upload.

In neither branch can the script assume that the plugin is unchanged.